**We're switching our Sign in with Claude start step to PAR. After the user approves and the callback arrives, where do the values for my checks come from?**

They come from what your back end stored when it made the pushed authorization request (PAR), the server-side POST that starts the sign-in. Three saved values carry through the next steps:

- Step 2 checks the callback's `state` and `iss`, using your stored `state`.
- Step 3 exchanges the authorization code and sends the stored code verifier with it.
- Step 4 validates the ID token, using the stored `nonce`.

So save `state`, `nonce` and the code verifier in the user's session at push time, and read them back when the callback lands. PAR doesn't remove any of these steps. Sign in with Claude is currently a beta service.